**`block.type == "text"` in the Python SDK**

`block.type == "text"` is the test that picks out the answer among the content blocks of a Claude Messages API response. It's needed because `claude-opus-5-6` might skip thinking on a simple question and return a `text` block alone, whereas another response has a `thinking` block ahead of it. Position is therefore unreliable. After the lookup, whitespace is trimmed and the result is compared with the expected values:

```python
answer = next(
    (block.text.strip() for block in message.content if block.type == "text"), None
)
if answer not in ("A", "B", "C"):
    raise ValueError(f"Unexpected answer: {answer}")
```